An on-call cheat sheet is taking shape at a hardware-store franchise. The developer wants each error from the trial call to the prompt-vetting server paired with a first thing to check.

The trial call is **Test connection** in Inference hooks, where a Claude Enterprise organization points Claude at its AI security server for allow or deny verdicts. Four of its failure results map like this:

- **URL rejected:** the URL failed a structural check. Use an `https://` URL on port 443.
- **Timeout:** no verdict came back within the timeout.
- **Non-200 status:** the server answered with some status other than 200. Verdicts must be HTTP 200, and redirects are not followed and count as failures.
- **Unparseable response:** the server did respond, but its body isn't a valid verdict.

The last two results mean the server was reached, so attention goes to its status code or response body.